An operations engineer named Halima has two jobs that call Claude. One is a nightly report that sends a long template once every 24 hours. The other is a busy help-desk bot that sends the same long instructions every few seconds. She wants to know which one could reuse Claude's earlier work.

Prompt caching fits the help-desk bot. Claude Academy's course on Claude with Google Cloud's Vertex AI teaches that the prompt cache lives for 5 minutes, so the feature is useful only when the same content is sent repeatedly, a pattern that is very common in real applications. The nightly job would write to the cache and find it gone long before the next run. For the bot, Halima adds `"cache_control": {"type": "ephemeral"}` to the instructions block, and requests arriving within the cache's lifetime read the stored work.